Before moving a travel-booking bot to Claude Fable 5.2, a developer replays request bodies logged on an older model to see how often history edits invalidate earlier reasoning. Many come back as 400s, and she starts counting them as breaks.

Some of those requests may never have reached the preserved-thinking check, which matches replayed `thinking` blocks against the conversation that produced them. Claude Fable 5.2 rejects these request shapes before that check runs:

- `thinking.type` set to `enabled` or `disabled`
- a forced `tool_choice` of `any` or `tool`
- an assistant prefill as the last message
- non-default `temperature`, `top_p` or `top_k`

Such a rejection says nothing about whether her bot edits history. She should list which of these shapes appear in the captured requests and convert them before replaying for measurement, so that the requests get as far as the check.